Choosing permissions for a fine-grained GitHub token starts with what the agent will do in its Claude Managed Agents (beta) session. If a clone is all it needs, for instance to summarize an architecture, `Contents: Read` is sufficient. If it will push changes or create pull requests, the token needs `Contents: Read and write`. In both cases the Personal Access Token must have access to the repository and is mandatory, passed as `authorization_token` on the `github_repository` resource.